A ham-radio logging program in Rust asks Claude to explain propagation conditions. Its maintainer has a live response open but has read only one item from it, so the window shows almost nothing of the answer.

A stream in the Claude API Rust SDK is a sequence of events, and the program has to keep pulling them. Each `stream.try_next().await?` yields the next event inside `Some`, so a `while let` loop runs for as long as events keep coming:

```rust
let mut stream = client.messages().create_stream(params).accumulate().await?;
while let Some(event) = stream.try_next().await? {
    if let Some(text) = event.text_delta() {
        print!("{text}");
    }
}
```

The `?` passes an error up to the calling function. The stream is declared with `let mut`, and the loop body handles one event per pass. A program that wants only the complete message can skip this loop and call `final_message()`.